**Self-test: writing traces from a Python eval runner**

Teams that use `/claude-api build-eval` in a Python project may write their own runner for the claude-api skill's eval report. Read this snippet, which saves one transcript, and answer the questions before checking the answers.

```python
import json

turns = [
    {"role": "system", "content": "You are a helpful trading assistant."},
    {"role": "user", "content": "What's AAPL trading at?"},
    {"role": "tool_call", "name": "get_quote",
     "content": json.dumps({"symbol": "AAPL"}, indent=2),
     "thinking": "Need the current price."},
    {"role": "tool_result", "content": "{\"price\": 187.42}"},
    {"role": "assistant", "content": "AAPL is trading at $187.42."},
]
```

**1. What filename pattern and top-level JSON type does this need?**
It is written to `traces/<id>_rep<k>.json`, and the top level is a list of turns.

**2. Why does the code call `json.dumps` with `indent=2`?**
A `tool_call` turn carries its arguments as a pretty-printed string in `content`, alongside the tool's `name`.

**3. Could the price be folded into the `tool_call` turn?**
No. Tool output gets a separate turn with the role `tool_result`.

**4. Is `thinking` mandatory?**
The field is optional. Here it holds the thinking that preceded the tool call.

**5. Can the output directory be called `first_run`?**
The report builder would silently ignore it. The accepted names are exactly `baseline` and `v<N>`, such as `v1` or `v2`. For a later variant, a descriptive name goes in the first line of `change.md`.